Whether local video capture has started, stopped or failed is one question in a Zoom Video SDK for Web app, and whether a given user's video has become active or inactive is another. The first is answered by a `state` of `'Started'`, `'Stopped'` or `'Failed'` from `video-capturing-change`. For the second, a `VideoActiveState` value and a `userId` come from `video-active-change`.

```typescript
client.on('video-capturing-change', (payload: {
  state: 'Started' | 'Stopped' | 'Failed';
}) => {});

client.on('video-active-change', (payload: {
  state: VideoActiveState;
  userId: number;
}) => {});
```